The owner of a barbershop connected his checkout system and expected it to reveal what he paid the freelance barbers who covered weekends. His year-end contractor list shows nothing from it, and he wonders whether something broke.

According to the tax-season-organizer skill in Anthropic's Small Business plugin, that result is expected: Square contributes nothing to the 1099-NEC list, the year-end list of paid contractors. The skill gives the reasons. Square exposes no payments to external parties through the connector, its payouts go to the business's own bank, and contractor pay lives in Square Payroll, which the connector does not reach.

The skill tells Claude to say this about Square by name in the Sources section of the output rather than leave it out silently. The barber can then see that Square was considered and why it added no payees.